You may want one alert on Security posture activity to outrank another. The place to express that is the detection rule that raises each alert, not the stored event. When Anthropic Compliance API Security posture activities are converted to Open Cybersecurity Schema Framework (OCSF) 1.6.0, a `cleared` attestation and a `renewed` one receive the same Informational level, as does every other event: `1` in `severity_id`.